**Can a removed channel be treated as fully erased?**

No. An artifact may survive because a person owns it now or because it predates the channel's current ID. Some sessions that expired or were restarted may persist with their transcripts. Workspace notes that Claude saved from the channel can remain, and so can files on an organization's self-hosted runners. These leftovers are among the limits of Claude Tag channel removal, which Claude Enterprise organizations alone can perform through the beta Claude Tag API.